Refreshing your system's CA certificates is one way to get past TLS errors such as `curl: (35) TLS connect error` when installing Claude Code. Mac users do this by updating macOS: the system curl relies on the Keychain trust store, and an operating system update brings newer root certificates. Ubuntu and Debian users do it through apt, with the `ca-certificates` package:

```bash
sudo apt-get update && sudo apt-get install ca-certificates
```